Project tag values can differ between rows for a single project in Claude Platform's Usage and Cost Analytics API (reports by project and project tag, beta, header `analytics-usage-cost-2026-08-24`). The report gives a separate row to each value that has usage or cost in the range. So if the value was set, changed, or removed during that range, the same project ID is listed more than once, each time with a different value. This is expected and is not an error in the report.